The assistant message is where saved output belongs when resuming a broken Claude Messages API stream on Claude 4.5 models and earlier. The client creates a new API request, puts the partial response (the content received before the error) at the beginning of a new assistant message, and streams that request to get the remainder. Claude 4.6 and later models do not follow this pattern; they take the partial response in a user message along with an instruction to continue. Neither form applies to streams with structured outputs or strict tools, which are resent from scratch.